**Suggestions and insights during catalog exploration**

Contextual suggestions, relevant insights and suggestions for the next best action are what one Claude marketplace listing promises to people looking through the AWS Marketplace catalog. The listing stresses that these arrive "all within Claude" while the exploration is under way. The plugin making this claim is AWS Marketplace, listed on claude.com.